**A teammate reports that our plugin's skills can't be used, and I never saw `registration_pending`. Where do I start looking?**

Rule out two things first: the version's content scan and the plugin's installation settings. If both are fine, suspect an incomplete registration of the skills with claude.ai. Uploads that failed in other ways can cause it too, and no Plugins API field shows whether registration completed.

The repair depends on whether the plugin is pinned:

* **Not pinned:** Follow the `registration_pending` steps, which begin with uploading the same files again.
* **Pinned:** Upload the files as a new version and then set `served_version_id` to that version. While the plugin is pinned, an upload alone registers nothing, and neither does setting the version that is already served.